**Design note: context plan for a document research assistant on Claude Platform**

**Goal.** Users upload PDFs and screenshots, then question Claude about them over long sessions through the Claude API.

**Where the documents live.** Claude's training corpus and its context window are different things. The window is the model's working memory, meaning all the text it can reference while generating a response, with that response included. The assistant places the user's files in the request so that Claude can refer to them.

**Upload limits.** A single request accepts up to 600 images or PDF pages, and only 100 when the model has a 200k-token context window. The upload step checks the count against the model in use. It checks request size too, since many images or large documents might run into request size limits while the token count is still under the window limit.

**Long sessions.** Sessions will eventually approach the window limit as they grow. The design relies on server-side compaction, Claude Platform's primary strategy for managing context in long-running conversations and agentic workflows.

**File selection.** The assistant sends only the files relevant to the user's line of questions. A larger window would fit more material, but accuracy and recall fall as tokens pile up, which is known as context rot. The design gives the choice of content the same weight as the size of the window.